The Small Business plugin, Anthropic's set of 44 skills for helping Claude users run a small business, states its version at the end of its README. There the current version is given as 1.35.4, with the date 2026-12-16. That README is the file small-business/README.md in the GitHub repository anthropics/knowledge-work-plugins.